A maintenance supervisor who liked a hackathon demo for spotting failing machines wants to know whether its design will live on somewhere. For ARIA (Adaptive Runtime Intelligence), part of the answer lies with co-builder Idriss Benguezzou, a French industrial-software engineer with a Master's in data/AI.

As Anthropic reported on June 15, 2026, in its article on the Built with Opus 4.7 hackathon winners, Benguezzou planned to fold three parts of ARIA into his own industrial IoT platform: the agent architecture, the KB schema and the signal pipeline. He knew these pieces closely, having mapped out the idea and most of its architecture for a while, and having handled the KB schema, threshold evaluation and anomaly detection himself. His credits were to go toward more building and experimentation.